Devon, a caseworker at a family services agency, wants Claude to tidy up his case notes but isn't sure whether he may paste them in. Under the example AI use policy in Claude Academy's nonprofit tutorial, client-identifying information is an ask-first item, meaning he takes the use case to the policy owner before starting. That category includes names, service history, assessments, case notes and anything about minors.

In some programs, simply being known as a client is sensitive. The policy owner therefore decides once, for the organization, whether client names are ask-first or off-limits.

Devon also has to check what the notes contain. Health and disability details stay out unless the organization has the HIPAA-ready version of Claude, which is available on Enterprise plans only and not on Team. Immigration status is handled the same way as health details.